A coding bootcamp gives students a third-party (3P) deployment of Claude Desktop. The lab administrator wants the built-in web view in the Code tab to be a place for checking the apps students run on their own machines, with no wandering off to outside websites.

Claude Desktop v1.22209.0 (2026-07-16) added `disableBrowserExternalNavigation` for 3P deployments. An admin sets it to `true` in Claude Code's `managed-settings.json`:

```json
{
  "disableBrowserExternalNavigation": true
}
```

With that value, the Code tab's Browser pane is limited to localhost, the address of the user's own computer. The limit holds for both users and Claude, so neither a student nor the agent can navigate the pane to an external site. Local dev servers and file previews are unaffected, so students can still view their running projects.